**Why some Claude Code users are never asked to share a transcript**

An organization may have zero data retention, may have turned off product feedback through organization policy, or may have set `CLAUDE_CODE_DISABLE_NONESSENTIAL_TRAFFIC`. In each of those cases, its Claude Code users do not see the question "Can Anthropic look at your session transcript to help us improve Claude Code?" That question, which other users may get as an optional step after rating a session, is the transcript-share follow-up.